# Code review: a custom tool handler for Claude Managed Agents (Python)

A pull request added this branch to a Python loop that follows dynamic workflow runs in a Claude Managed Agents (beta) session. A custom tool is one that the client runs itself, and `call_tool` is the team's own function.

```python
case "agent.custom_tool_use":
    result = call_tool(event.name, event.input)
    client.beta.sessions.events.send(
        session.id,
        events=[{
            "type": "user.custom_tool_result",
            "custom_tool_use_id": event.id,
            "content": [{"type": "text", "text": result}],
        }],
    )
```

**What is right.** The reply has the correct shape. Its type is `user.custom_tool_result`, `custom_tool_use_id` is the `id` of the `agent.custom_tool_use` event being answered, and the result travels as a text block.

**Comment 1: the permission check is missing.** A call is run and answered on arrival only when `event.evaluated_permission` is `"allow"`. A guard on the `match` case expresses this.

**Comment 2: a refusal crashes the loop.** The server can return a 400 when the answer comes after it archived the thread that made the call. Catch `anthropic.BadRequestError`, log the message and keep reading.

```python
case "agent.custom_tool_use" if event.evaluated_permission == "allow":
    result = call_tool(event.name, event.input)
    try:
        client.beta.sessions.events.send(
            session.id,
            events=[{
                "type": "user.custom_tool_result",
                "custom_tool_use_id": event.id,
                "content": [{"type": "text", "text": result}],
            }],
        )
    except anthropic.BadRequestError as error:
        print(f"Answer to {event.name} refused: {error.message}")
```

**Comment 3: calls that pause need their own branch.** With the guard in place, a call paused for confirmation (`always_ask`, or `auto` with no determination) waits indefinitely. Add a branch for each `agent.tool_use`, `agent.mcp_tool_use` or `agent.custom_tool_use` whose `evaluated_permission` is `ask`. It should deny when nobody is attending, and it must not approve everything, because that turns `always_ask` into always allow.